**Q: I'm new to this. When Claude for Manufacturing gives our admin setup instructions, is it writing them from general knowledge of how connectors usually work?**

It is told not to. The `custom-connector` skill has Claude quote setup steps word for word from `reference/known-systems.md`. Steps for the plugin's four supported connectors come from that file's setup-steps table. Steps for an MCP server that a vendor publishes itself, such as Limble's or Onshape's, come from its "Vendor-published MCP" table. Claude must never paraphrase a row or add a step the row does not contain. The skill names two additions to avoid: "install it from the connector directory" and "sign in and authorise."